**Where are assumptions and typed-in numbers supposed to be explained in a workbook built with Anthropic's xlsx skill?**

They belong where the reader will see them. The xlsx skill (anthropics/skills on GitHub) tells Claude to document every assumption and every hardcoded number either in a cell comment or in an adjacent cell at the end of a table. When a real reference exists for the figure, Claude is to cite it, and the skill shows this format:

`Source: Company 10-K, FY2024, Page 45, Revenue Note, [SEC EDGAR URL]`

For a number that the user supplied, the instruction is to say plainly that it came from the user.